`[DEFAULT]` markers in an ip-legal plugin config show settings that the user was not asked about. They appear when Claude has asked only about role, practice setting and integrations (Part 0) and practice-area mix (Part 1). Claude's closing message explains: "When a skill's output feels off, that's usually a default you should tune — it'll tell you which." It adds that `/ip-legal:cold-start-interview --redo` runs the whole interview anytime. This shortened route is the quick start path of the `cold-start-interview` skill in anthropics/claude-for-legal.